One `catch` block can receive quite different Claude API failures, and an application may want a different message for each. A rate limit is reported as `"rate_limit_error"`, an overload as `"overloaded_error"`, and other types exist too.

```php
try {
    $client->messages->create(...);
} catch (\Anthropic\Core\Exceptions\APIStatusException $e) {
    echo match ($e->type?->value) {
        'rate_limit_error' => 'Rate limited',
        'overloaded_error' => 'Overloaded',
        default => 'Other API error',
    };
}
```

In the Anthropic PHP SDK, the property that makes this branching possible is `->type` on `APIStatusException`.